**About 967K tokens instead of about 934K**

About 967K tokens is the point at which a Claude Code session on the 1M window now auto-compacts when it runs Sonnet 5 with the default setting. The earlier figure was about 934K tokens. The later trigger comes from Claude Code 2.1.247, which changed the default auto-compact window of Sonnet 5 to its full 1M context.